**Auditing streaming code before installing 1.x**

Streamed Claude API output in Python deserves two searches ahead of a move to the `anthropic` SDK 1.x. One looks for branches that test an object's type with `isinstance` against `Stream`, since those checks need a new target. The other looks for a `stream=` argument given to `parse`, a form that breaks and is rewritten to call `messages.stream()`.

```bash
grep -rnE "isinstance\(.*Stream|parse\(.*stream=" src/
```